A wedding-planning startup wires up its verification job in the same week the feature is switched on, and each run ends incomplete with "not found" responses. Nothing is misconfigured. An organization's Access Transparency transparency log (beta) comes into existence only when Anthropic records its first Access Transparency event, and until then all transparency log endpoints answer `404`. `axt-verify`, Anthropic's open-source verifier, reports this as exit status `3`, meaning the run could not complete. Leave the job scheduled. Two later conditions change the reading. If the endpoints still return `404` more than a few days after the Activity Feed first shows an Access Transparency event, escalate. And after any run has succeeded, a status `3` that keeps recurring is no longer the expected startup state and should be escalated too.